In the last few days of every month, the accounting team at Lucia's manufacturing firm closes the books, leans hard on Claude, and runs out. Lucia, an Owner in Claude Enterprise, spends those evenings approving urgent requests one after another, then hears nothing for three weeks.

Predictable peaks call for planned room in the spend caps. For a Claude Enterprise group with spiky work, such as month-end analyses or seasonal load, there are two ways to provide it. One is a higher group cap, the per-member limit that each member of the group inherits. The other is per-member overrides, individual limits that are set for the spike and removed afterward.

Either one replaces repeated emergency approvals. Lucia could set overrides for the accountants before the close and remove them once it ends. If she prefers a higher group cap, that change is the budget owner's call.